# Annotated settings: a data-cleaning agent on Claude Fable 5.1

An agent that cleans spreadsheets over many turns on the Claude API uses `claude-fable-5-1` with the four Messages API settings below. All four reflect behavior announced on September 1, 2026.

**1. Tool choice**

```json
"tool_choice": {"type": "auto"}
```

On Claude Fable 5.1 and Claude Mythos 5.1, the types `any` and `tool` were unsupported at launch and returned a 400 error, while `auto` and `none` were unchanged. The agent gets schema-conformant tool inputs from strict tool use. Structured outputs is the other route.

**2. Visible progress**

Setting `thinking.display` to `"updates"` (beta, header `thinking-display-updates-2026-08-18`) returns as text the short progress updates that Claude Fable 5.1, Claude Mythos 5.1, and Claude Fable 5 write between tool calls. At most one `thinking` block precedes a tool call. Reasoning still arrives with an empty `thinking` field, just as under `"omitted"`.

**3. A different effort for the hard sheet**

Effort controls thinking depth. When a difficult sheet arrives, the agent appends a `role: "system"` message containing `output_config.effort` to `messages`. Later turns use the new effort and the prompt cache is preserved. This beta needs the `mid-conversation-output-config-2026-07-01` header and covered Claude Fable 5.1, Claude Mythos 5.1, and Claude Opus 5.

**4. A reminder for one turn**

```json
"role": "system",
"clear_at": "next_user_message"
```

These two fields on a mid-conversation message make it turn-scoped (beta, header `mid-conversation-system-clear-at-2026-08-21`). The message renders for the current turn only and afterward sits in the history at no token cost. A reminder such as "three sheets remain" can therefore be sent each turn without accumulating, and it invalidates neither the prompt cache nor later thinking blocks.